**Troubleshooting: the webpage Claude built looks plain**

*Symptom.* You asked Claude for a custom webpage, such as a portfolio, and it works, but the fonts are standard, the colors look like defaults, and the spacing is merely adequate.

*Cause.* Claude can sometimes settle on functional design choices. Getting more varied output is a matter of trying different prompting techniques.

*Remedies.* Four techniques are worth trying:

- **Name a quality benchmark.** Give Claude a level to aim for with phrases like "top-tier consulting report" or "premium SaaS product."
- **Assign an expert role.** Framing Claude as a domain expert, as in "approach this as a senior designer would," is another way to raise the design quality.
- **Request a self-review.** Ask Claude to grade its own output against high quality standards and then refine it.
- **List what to leave out.** Instructions such as "avoid generic corporate blue" or "don't use default typography" steer Claude away from default choices.

A follow-up message that uses several of these might read:

```text
Approach this as a senior designer would. Don't use default typography,
and avoid generic corporate blue. Grade the current page against the
standard of a premium SaaS product, then refine it.
```

*If the next version still falls short.* Reaching a final design can take iteration. After Claude's first output, and after each later one, work out what the page lacks and prompt for those improvements. One round might deal with type and color, and the next with a layout that still feels too regular.